"Local" and "remote" are the common labels for where a Model Context Protocol (MCP) server runs. The filesystem server that Claude Desktop launches is a local MCP server: it runs on the same machine because it uses the STDIO transport. The official Sentry MCP server is a remote MCP server: it runs on the Sentry platform and uses the Streamable HTTP transport.